`files/_data.jsonl`, found in a Compliance API ZIP export of a Claude Data dashboard or Claude Motion film, has one JSON object per line, and each object has a `type`. A `record` line has `collection`, `key` and `data`. The `end` line comes last and has `whole`. If records may be missing, the file is named `files/_data.partial.jsonl` and `whole` is `false`.